An HR admin working in Claude may need to check a member roster, look back through payroll history, or open a paystub. The same admin may also want time-off balances and requests, or information about deductions. For companies with a Justworks account, each of these record types is available through one entry in the Claude marketplace, the Justworks Official MCP Server.